**Q: My plan is the Managed Agents version of the merchant agent, pointed at Google Cloud. Which setting switches it over?**

That pairing isn't among the blueprint's deployment options. In Claude for commerce, the open-source blueprint for shopping and merchant agents, the Claude Managed Agents path runs on the Claude API. Platform choice comes with the other two implementations. The Messages API runtime and the Claude Agent SDK runtime can target Claude Models on Google Cloud (Google managed), Amazon Bedrock, Microsoft Foundry, your own gateway, or the Claude API. So decide which matters more to you: keep Managed Agents and run on the Claude API, or keep Google Cloud and build the merchant agent on the Messages API or Agent SDK runtime.